# Changing permissions from code: `PermissionUpdate` in the Python Agent SDK

The Python Agent SDK represents a programmatic change to permissions as a dataclass called `PermissionUpdate`. A `can_use_tool` callback, which replaces the interactive permission prompt, can return a list of these objects in the `updated_permissions` field of a `PermissionResultAllow`.

Only one field is required. `type` names the operation, and it takes one of six strings that fall into three families. Each family reads its own fields:

| Family | `type` values | Fields used |
| :- | :- | :- |
| Rules | `"addRules"`, `"replaceRules"`, `"removeRules"` | `rules`, `behavior` |
| Mode | `"setMode"` | `mode` |
| Directories | `"addDirectories"`, `"removeDirectories"` | `directories` |

`rules` holds a list of `PermissionRuleValue` objects, and `behavior` is `"allow"`, `"deny"` or `"ask"`. `mode` takes a `PermissionMode` such as `"acceptEdits"` or `"plan"`. `directories` is a list of strings. All four are optional with a default of `None`.

A `PermissionRuleValue` is itself a small dataclass that describes one rule to add, replace or remove. Its `tool_name` string must be supplied, while `rule_content` is an optional string that stays `None` when left out.

The last field, `destination`, says where the update applies. The choices are `"userSettings"`, `"projectSettings"`, `"localSettings"` and `"session"`, and the default is `None`.

```python
switch_mode = PermissionUpdate(
    type="setMode",
    mode="acceptEdits",
    destination="session",
)

ask_for_bash = PermissionUpdate(
    type="addRules",
    rules=[PermissionRuleValue(tool_name="Bash")],
    behavior="ask",
    destination="projectSettings",
)
```

The first object switches to `acceptEdits` mode with the session as its destination. The second adds an `"ask"` rule for the Bash tool and directs it to project settings.